Two friends compare notes on their monthly close. The florist, on Xero, got a list of unmatched bank lines first. The plumber, on MYOB, didn't, and he suspects something was missed.

The month-end-prep skill in Anthropic's small-business plugin explains the difference. Its bank-feed-first check, which lists unreconciled bank lines naming a payment processor before any CSV match, applies to any ledger that carries a bank feed with a reconciled state. That is the usual case in Xero, and it covers QuickBooks bank-feed lines when the connector exposes them. MYOB holds no bank side, so there is no feed to check. Zoho Books exposes balances but no bank-transaction list. A close on MYOB or Zoho Books therefore goes straight to the CSV match, which is the path the plumber's close took.